A QA engineer borrowed a colleague's setup tip last week. Now, whenever Tomasz types `claude`, he gets a table of background jobs, when all he wants is an ordinary chat about one broken test.

That table is Claude Code's agent view (in research preview), and it opens because the `defaultToAgentsView` setting is on. Tomasz doesn't have to undo the setting to get a normal conversation. Passing a prompt starts a regular session:

```bash
claude "fix the login test"
```

If he prefers the old behavior permanently, he turns the setting off:

```text
/config defaultToAgentsView=false
```

That command works in a regular session, and it also works in a session he attaches to from agent view, which means opening a row's full conversation.